Bar prep users want questions right away, according to Anthropic's law-student plugin, so setup for them ends in drilling. Claude is told to ask which MBE subject worries the student most. For a drill-me learner, one who prefers being questioned to being given explanations, it follows with a first question on that subject and an instruction not to look it up. This applies when the student's role is "Law student studying for bar" or they mentioned preparing for a bar exam. The rule belongs to the `cold-start-interview` skill in the claude-for-legal repository.